In Anthropic's clinical-note-extract skill (healthcare plugin, anthropics/healthcare repository), `experiencer` is the assertion axis that records whom a clinical finding is asserted of. It accepts `patient`, `family_member` or `other`, and `patient` is the default. A finding asserted of a relative is coded `family_member`. One asserted of a donor, a fetus or another non-patient is coded `other`. The axis is set independently of the two others, `presence` and `temporality`.